Removing a participant's video elements from the DOM in a Zoom Video SDK for Web app takes a type check first, because the detach call may hand back either an array or a single element. Cleanup code should branch on `Array.isArray(elements)` and then call `.remove()` on each array member or on the one element. The call with this variable return value is `await stream.detachVideo(userId)`, as shown in the video-rendering guide of the Zoom plugin for Claude.

```javascript
const elements = await stream.detachVideo(userId);
if (Array.isArray(elements)) {
  elements.forEach(el => el.remove());
} else {
  elements.remove();
}
```